A contributor has just been made a maintainer of one of the official Model Context Protocol (MCP) SDKs. He would like a seat where tier reviews and cross-language design are discussed, and he starts drafting a separate application.

The draft is unnecessary: maintainers of any official MCP SDK are members of the MCP SDK Working Group by default. The group's members are the maintainers of each official SDK, as recorded in two places: MAINTAINERS.md in the modelcontextprotocol/modelcontextprotocol repository, and the corresponding roles in the modelcontextprotocol/access repository. He can confirm that his new role appears in both. Where approval of a working group member is the decision at hand, the authority lies with WG Member sponsors.